**A report grouped by course name shows a blank group**

Diego summarises his sales department's Claude Academy training by course name. One day the summary gains a group with no name at all.

His data comes from the Claude API's List Academy Enrollments endpoint, `GET /v1/organizations/academy/enrollments`. In each `BetaAcademyEnrollment` object, `course_title` holds the course's current title in English, and it is null once the course is no longer offered to the organization. That explains the blank.

Two identifiers serve better as keys. `course_id` identifies the course and starts with `acco_`, as in `acco_tk9do23ky8ac`. `id` identifies the enrollment, meaning one member's progress in one course, and starts with `acen_`, as in `acen_01HXYZABCDEFGH`. Diego groups by `course_id` and uses the title only as a label.

Only Claude Enterprise organizations have this endpoint. Claude Platform (Claude Console) organizations and those with HIPAA readiness enabled do not.